Where should a timer go? A hobbyist who maintains a crossword-clue generator on the Claude API wants to measure how long each clue takes and is about to paste clock readings straight into the function that serves puzzle setters.

Timing code added to measure Claude API latency has two proper homes. The first is the eval's runner, the script that executes the project's quality tests against a set of tasks. The second, for an application with no logging of its own, is behind a flag.

This project has an eval that scores clues, so the timers go into its runner and the serving function stays as it is. Settings that are only being measured, such as a trial configuration, follow the same rule and live in a test runner or behind a flag.